No storage of API responses and no use of MCP traffic for training AI models: these are the two data-handling claims made about Bitsight on its Claude marketplace listing. Both describe Bitsight's own practice. They concern the responses and traffic involved when Claude works with an organization's Bitsight data through the Bitsight MCP server.